**Briefing: How Saga Keeps and Returns Project State**

*What it is.* The Claude marketplace lists a plugin named Saga — Project Tracker for AI Agents. In the listing's words it is a "Jira-like project tracker MCP server for AI agents", that is, a server whose tools an AI agent calls. The listing describes it as "SQLite-backed, per-project scoped, with full hierarchy and activity logging", and gives the purpose as keeping LLMs from losing track.

*Where the data lives.* Saga writes to a SQLite file called `.tracker.db`. There is one such file per project, each is self-contained, and the listing claims zero setup.

*How changes are recorded.* An activity log runs automatically and tracks every mutation, meaning every change made to the data.

*How data moves.* A full project can be exported and imported as JSON, which serves both backup and migration.

*How an agent regains context.* One call to the `tracker_dashboard` tool produces a full overview of the project along with a natural language summary. The listing presents that single call as giving the full context for resuming work.

*What the agent can call.* Saga has 31 focused tools with safety annotations. Besides `tracker_dashboard`, they include `tracker_init`; `project_create`, `project_list` and `project_update`; `epic_create`, `epic_list` and `epic_update`; `task_create`, `task_list`, `task_get` and `task_update`; and `subtask_create`, `subtask_update` and `subtask_delete`.